**Q: I use agent teammates in split panes in Claude Code. After I ran `/clear`, a plan approval seemed to get lost, and a teammate left running after its lead ended gets refused. Why?**

Claude Code 2.1.323 (November 12, 2026) changed split-pane agent teammates to check that requests come from their team lead. Two consequences match what you saw. A teammate that outlives its lead has its asks refused. And plan approvals must be re-sent after `/clear` or `/resume`. For the lost approval, send it again; the same step is needed any time either of those two commands comes in between.